**The SDK has no pause method, so do I need raw HTTP to reset idle time as well? I'd prefer Python.**

The Python SDK handles this part. On a self-hosted Claude Managed Agents server, list the agent's idle sessions and call `update` on each with only the session ID, which makes it a no-change update:

```python
client = Anthropic()

for session in client.beta.sessions.list(
    agent_id="agent_local_011CYm1BLqPXpQRk5khsSXrs", statuses=["idle"]
):
    print(session.id, client.beta.sessions.update(session.id).updated_at)
```

Swap in your agent's ID. The loop prints each session's ID and `updated_at`. Run it as an administrator, from a terminal that points at your server. If the agent is paused, wait until it reaches `paused`, and run the loop just before you unpause.